**Deciding when Claude checks with you in Cowork**

During a Claude Cowork session, Claude takes actions on the way to the outcome you described, and using one of your connectors is an example. How often it stops to ask first is your choice, made in the picker under the message box on accounts that show **Chat** and **Cowork** separately. To read what an entry means before selecting it, hold the pointer over it and the menu's description appears. The setting you are choosing there is called the approval mode.